**Can Claude Code respond to a Telegram message while I'm away from my desk?**

*My session is running, I've stepped out, and I'd like to poke it from a chat app. Possible?*

Yes, with a channel. In Claude Code, a channel is an MCP server that pushes events into a session that is already running, which lets Claude react to things that happen when you aren't at the terminal. A channel can work in both directions: Claude reads the incoming event and sends its reply back over the same channel. Channels are in research preview, and that preview includes Telegram, Discord, and iMessage, so your Telegram case is covered.